CAISey is a listing in Anthropic's Claude marketplace, found at claude.com/marketplace/plugins/caisey, and the listing page carries an "Add to Claude" option. Its function is to give users of the CAIS platform access to data about alternative investment products. The data in question is what has been made available on the CAIS platform itself.